**Citation granularity in the Claude API: plain text and custom content documents**

The citations feature of the Claude API lets Claude point to the passages of supplied documents that support its answer. It is supported on all current Claude models. Granularity means the size of the passage that a citation covers, and it depends on the type of document that the developer sends.

A plain text document is supplied as raw text, and the API chunks it into sentences automatically. Claude can cite several sentences together in one citation, but it does not cite text smaller than a sentence. The developer does not choose the boundaries.

A custom content document hands that decision to the developer, who gets complete control over granularity. The developer defines the chunks, which may be of any size, and in doing so sets the minimum citation unit.

The Claude Cookbook citations notebook, which uses `claude-sonnet-5-5`, shows the difference with one set of help center articles for a fictional company called PetWorld. Sent as plain text documents, the articles are cited at sentence level. Sent as custom content documents with one chunk per article, the same articles are cited whole. The text is identical in both runs, and the document type is what changes the citation behavior.

The citation's format also follows the document type. Plain text produces `char_location` citations, PDFs produce `page_location` citations, and custom content produces citations with `"type": "content_block_location"`. In the notebook's example output, a custom content citation sits in the `citations` array of a response text block and carries a `cited_text` field and a `document_title` field.